business-pulse is a skill in the Claude Small Business plugin that produces a single page for the owner. The page covers cash, the sales trend, the pipeline, this week's calendar, and the one thing that most needs the owner. Its listed tools are all connectors, meaning all of the tool links bundled with the plugin. A Pro, Max, Ultra, Team or Enterprise plan is needed to add the plugin.